**The MCP Inspector deep link for a rendered MCP App**

A deep link is a URL for the web MCP Inspector, and one such link leads to the rendered widget of an MCP App (a tool with a UI widget):

```
http://127.0.0.1:6274/?serverUrl=<encoded url>&transport=http&autoConnect=<TOKEN>&openApp=<tool>&appArgs=<base64url(JSON)>&autoOpen=<TOKEN>
```

`appArgs` holds the tool's arguments as base64url-encoded JSON. Both `autoConnect` and `autoOpen` must equal the session token. `autoOpen` needs the same gate as `autoConnect` because it fires a tool call straight from the URL.